Claude in Chrome, the extension that lets Claude read, click, and navigate websites for users on paid plans, requires the Google Chrome browser. It is not supported on other Chromium-based web browsers, and it is not supported on mobile devices. Installation therefore begins by opening a Google Chrome browser window and finding the extension in the Chrome Web Store.